Two bare strings, one wrapped timestamp and one nested struct describe a new OAuth credential for an MCP server in a Claude Managed Agents vault. The strings are the server URL and the access token. The timestamp is the expiry, a `time.Date(...)` value inside `anthropic.Time`. The nested struct, `anthropic.BetaManagedAgentsMCPOAuthRefreshParams`, holds `TokenEndpoint`, `ClientID`, `Scope`, `RefreshToken` and `TokenEndpointAuth`. In the Go SDK's beta API, all four are fields of `anthropic.BetaManagedAgentsMCPOAuthCreateParams`.

```go
oauth := &anthropic.BetaManagedAgentsMCPOAuthCreateParams{
    MCPServerURL: "https://mcp.slack.com/mcp",
    AccessToken:  "xoxp-...",
    ExpiresAt:    anthropic.Time(time.Date(2026, time.April, 15, 0, 0, 0, 0, time.UTC)),
    Refresh:      refresh, // anthropic.BetaManagedAgentsMCPOAuthRefreshParams
}
```